**Interview questions for a platform role: skills and deployments in the Anthropic Terraform provider**

**1. How is an `anthropic_skill` assembled?**
A strong candidate says that the resource publishes a folder of files through `file` blocks. Every block sets `path` and one, never both, of `source` and `content`. `source` points at a file on disk and handles binary files, while `content` holds text in the configuration. The paths share a top-level folder with `SKILL.md` directly inside, such as `my-skill/SKILL.md`, and the folder's name matches the `name` in the frontmatter.

**2. An agent lists that skill in `skills` with no `version`. Which version does it use?**
It uses the latest version of the skill.

**3. An `anthropic_beta_deployment` names an agent with no `version`. Is the behavior the same?**
It is not, and this is the question that separates candidates. The deployment stays on its version when the agent gets a new one. An omitted `version` follows updates for a skill reference and holds still for a deployment.

**4. How would you make the deployment move with its agent?**
Reference the agent's `version` attribute:

```hcl
agent = { agent = { id = anthropic_beta_agent.reporter.id, version = anthropic_beta_agent.reporter.version } }
```

Every change to a Claude Managed Agents agent publishes a new version. With this form, the apply that changes the reporter also moves the deployment to that new version.

**Follow-up.** Ask where the resource is available on cloud platforms. `anthropic_beta_deployment` is listed for Claude Models on Google Cloud (Anthropic managed), but not for Claude Platform on AWS.